To copy your claude.ai history into Claude Desktop on a third-party provider (Claude Desktop on 3P), you authorize your work organization in the browser after clicking "Sign in to claude.ai…", then return to click "Fetch export" and "Continue." The Cowork & Code step asks how far back local sessions should go, and you can skip it. The Review step holds the "Import" button. A Duplicates step may follow, offering "Merge into existing" or "Keep separate" per project. All of this happens in the import wizard, opened with "Import…" under Settings > Import & export.